General Translation's connector for Claude covers the structure of a project as well as the translating itself. With it, Claude can manage the branches, file versions and tags inside a project on General Translation, an AI localization platform for software teams. Among the tools the connector lists are `create_project` and `get_project` for projects, and `create_branch`, `list_branches` and `list_branch_files` for branches.